**Grant from a Claude Managed Agents agent fails verification. What do I send back?**

Reply with an ordinary OAuth error, such as `invalid_grant` or `invalid_scope`, and issue no token. A workload authorization grant is the short-lived JWT that Anthropic posts to your token endpoint in the `assertion` parameter to identify an agent and its organization. Your authorization server checks its issuer, signature, type, audience, time window, resource, `aud_tenant` (if you use it), caller, scope and `jti`. A token is issued only when all of these pass, so one failed check is enough to return the standard error. The feature is in beta and available by request.